Custom Skills are the Agent Skills that you author yourself for Claude, as opposed to the pre-built ones from Anthropic. Their purpose is to package domain expertise and organizational knowledge. There are three ways to work with them: create them in Claude Code, upload them through the Skills API, or add them in claude.ai settings.